**Idle-break gate: same test, async tools or not**

The idle-break gate decides whether a Claude Managed Agents client leaves its stream loop when the session goes idle. It has two branches. An idle at `requires_action` means the client keeps reading, and every other idle means it stops. Creating the session with async tools, which let the agent work while calls run, leaves this test as it was. What async tools do change is when calls are answered: on arrival of each call's event, without waiting for an idle.